A teaching assistant named Wen is preparing a live notebook demo. She wants students to see a chatbot's reply first and, directly beneath it, the documents the chatbot pulled from the database.

The Claude Cookbook tutorial that builds a RAG chatbot with Claude and MongoDB (March 6, 2024) has a three-line Python pattern for this. RAG pairs a database search with a generated answer. The tutorial's function `handle_user_query` searches a MongoDB collection, calls `claude-opus-5-5`, and returns the answer text and the search results string:

```python
response, source_information = handle_user_query(query, collection)
print(f"Response: {response}")
print(f"\\nSource Information: \\n{source_information}")
```

The first `print` shows the answer after a "Response:" label. The second shows the retrieved articles under a "Source Information:" label. Wen sets `query` to a question string beforehand, and `collection` is the MongoDB collection that holds the article records and their embeddings.